A volunteer who keeps the membership database for a rowing club is about to open an interactive query builder in his browser. He wants to know where to make his choices, where to check them, and where to collect the text he will paste into Claude.

If the builder follows the data-explorer template from the Playground plugin for Claude Code, each of those jobs has its own place on the page. The template is for playgrounds, meaning self-contained HTML files, about data queries, APIs, pipelines or structured configuration.

The controls panel runs down the left side. The right side is split in two. Its upper part shows formatted output, which is either syntax-highlighted code or a visual diagram. Below it is the prompt output area with a "Copy Prompt" button. He adjusts the controls, watches the preview, and then copies the generated prompt back into Claude.